The Length Rule in the S&P Global plugin's `earnings-preview-single` skill keeps its single-company earnings preview concise, with a target of 4-5 pages when printed. Long multi-paragraph narratives are ruled out in favor of what the skill calls "tight, punchy bullet points". The skill describes the report it wants as dense with figures and data.